# Pull request description: connect a real test runner to our Python async tool loop

**Background.** Our loop for Claude's async tools (slow tools that report "still running" and deliver a result later, on models that support the feature) was copied from Anthropic's Python example. Its `run_tests` function is still the stand-in:

```python
stop = threading.Event()


def run_tests(package: str) -> str:
    if stop.wait(timeout=10):
        raise RuntimeError("The test run was stopped.")
    # Real output is untrusted: escape its angle brackets.
    return f"{package}: 227 passed, 1 failed (test_login)"
```

It runs no tests. It pauses for 10 seconds and returns a fixed line, or raises early if `stop` is set. Like the rest of the example program, it sends no progress updates.

**What changes.** The function body now launches our suite and returns its report. A real report is untrusted text, so the new body escapes its angle brackets before returning it. It also keeps watching `stop`, so that a stopped run still raises.

**What stays.** The tool definition is untouched. It carries no async flag; the only hint is the description, "Run the test suite of one package. A run takes minutes." Background execution comes from the loop's own code, which submits the work and answers with a `tool_result` that has `"status": "running"`.

The success result also keeps its shape:

```python
{
    "type": "tool_result",
    "tool_use_id": tool_use_id,
    "content": future.result(),
}
```

Here `future` is the handle of the background run. The `tool_use_id` is the one that the running result used, and there is no `status` key.

**For reviewers.** `future.result()` goes into `content` unchanged, so confirm that the escaping happens inside `run_tests`.